**Q: We fire off a lot of slow Salesforce API calls in parallel. Is there a ceiling on how many can be running at once, and what counts as slow?**

There is. The Salesforce REST API reference included with the `salesforce-api` skill, in the salesforce plugin of `anthropics/claude-tag-plugins`, lists among its hard limits a maximum of 25 concurrent long-running requests. A request counts as long-running when it takes 20 seconds or more. The cap concerns how many such requests are in progress at the same moment. The reference lists it separately from the rolling 24-hour API call budget, which the `Sforce-Limit-Info` header reports in the form `api-usage=<used>/<max>`.